**No budget approved yet. Can I still learn whether our history trimming breaks Claude's saved reasoning?**

Yes. The Claude API's `/v1/messages/count_tokens` endpoint costs nothing and samples nothing, yet it checks replayed `thinking` blocks against the conversation that produced them on preserved-thinking models such as Claude Opus 5.5 and later. Replay your captured requests against it in `error` mode with the preserved-thinking probe script:

```text
python3 shared/preserved-thinking-migration/drop_block_probe.py captures/ --yes --count-tokens --mode error
```

Each 400 marks a break. The limit is that this endpoint returns no `input_transformations`, the response array that lists affected blocks. You learn whether something is broken and where, but not how many blocks were dropped. That number needs a paid `/v1/messages` replay afterward.